**The scope pair `billing:attribution offline_access` can't be re-approved for new tokens (Linked billing, beta)**

`billing:attribution offline_access` behaves differently from `billing:attribution` alone when a linked customer approves it twice. In Claude Platform's Linked billing beta, a connection ties a customer's Claude organization to your user profile. If that connection already holds both scopes and the customer approves both again, the code exchange answers with `invalid_grant`. Nothing about the connection changes. Obtaining new OAuth tokens takes two steps: unlink the customer, then have them link again.